**PreModelSwitch hook event**

PreModelSwitch is a Claude Code hook event that runs before a model switch is applied, when the switch was requested by the user or by a client. A hook on this event can do three things: block the switch, require confirmation, or show what the switch will cost ahead of time. The event is available in Claude Code v2.1.251 or later.